At a faculty orientation, a music professor asks Jun, one of the people who manages the university's Claude account, how long the account's data is kept and how it is handled. Jun would rather point to an authoritative place than answer from memory.

For a Claude for Education account, that place is Anthropic's Privacy Center. Its commercial customers collection, at privacy.claude.com/en/collections/10663361-commercial-customers, offers comprehensive information about the account's data retention and handling. The Privacy Center includes:

- FAQs on Anthropic's policies
- Terms of service details
- Privacy controls information

If Jun later wants to change settings instead of reading about them, custom data retention controls are among the administrative features of Claude for Education, covered in the Claude Help Center article "Configure custom data retention controls".